# Questions and answers about effort in the Claude API

**What is effort for?**
The effort parameter offers several levels, and choosing among them is a trade between cost and quality. Effort also interacts with thinking, so the two settings are best planned together.

**Does a conversation have to keep one effort level from start to finish?**
No. The Claude API provides two ways to change effort in the middle of a conversation, both covered on the Effort Parameter page at platform.claude.com.

**How is per-message effort requested?**
The request carries a system message and a beta header. Four things need checking first: where that message must sit, at what point the change takes effect, how long the new level holds, and whether the platform and model in use are supported. The feature also defines its own errors and restrictions.

**Where does adaptive thinking come in?**
Adaptive thinking is used with effort levels. Its page explains the setup and shows usage examples written for Claude Opus 5.6.

**Can thinking be left off entirely?**
That depends on the model, because thinking configuration is not uniform across Claude models. The Models API is the way to check which models can run without thinking.

**What controls how thinking is displayed?**
Thinking has display options. They come with their own beta headers and streaming behavior, so a streaming client should be tested with the option it will use.

**Will every model write progress updates?**
This varies by model. The Thinking page identifies the models that write them and explains how thinking relates to effort.